**What does a starting NetworkPolicy for the Claude Code self-hosted Agent Proxy allow?**

The example policy, `agent-proxy-network`, is for runners in the same cluster and covers every pod in the `agent-proxy` namespace. It admits runner pods on 8443 and monitoring on 8081, and allows egress to `kube-dns` and to all addresses except blocked ranges:

```yaml
apiVersion: networking.k8s.io/v1
kind: NetworkPolicy
metadata:
  name: agent-proxy-network
  namespace: agent-proxy
spec:
  podSelector: {}
  policyTypes: [Ingress, Egress]
  ingress:
    - from:
        - namespaceSelector:
            matchLabels:
              kubernetes.io/metadata.name: claude-runners
          podSelector:
            matchLabels:
              app: claude-runner
      ports:
        - port: 8443
    - from:
        - namespaceSelector:
            matchLabels:
              kubernetes.io/metadata.name: <monitoring-namespace>
      ports:
        - port: 8081
  egress:
    - to:
        - namespaceSelector:
            matchLabels:
              kubernetes.io/metadata.name: kube-system
          podSelector:
            matchLabels:
              k8s-app: kube-dns
      ports:
        - port: 53
          protocol: UDP
        - port: 53
          protocol: TCP
    - to:
        - ipBlock:
            cidr: 0.0.0.0/0
            except:
              - <blocked-range>
        - ipBlock:
            cidr: ::/0
            except:
              - <blocked-ipv6-range>
```

Fit it to your cluster before applying it. If an orchestrator's `spawn-runner` hook starts runner pods, add the `app: claude-runner` label to those pods too.